Tavily's listing in the Claude marketplace explains how to use the plugin: once it is installed, a user asks Claude to search the web, and Claude will use Tavily automatically. The listing suggests prompts to try. One is "extract the content from this URL". Another is "research the competitive landscape for AI code editors and cite your sources".